The maintainer of a fiction-editing tool wants several backup models to try when Claude declines a passage, and a simple way to switch the behavior off in a test environment. He has been keeping a feature flag and a hand-written chain of retries.

The fallback list of the beta refusal fallback middleware covers both needs, in every Claude SDK that has the middleware. The list has no default, so he supplies it. Entries take the shape of an entry in the `fallbacks` request parameter and are tried in order, with no limit on their number. Passing an empty list turns the middleware off, which can replace his flag.

Any model may be named, but cost differs. A model outside the permitted fallback models still answers, at its normal price and with no fallback credit.